**Proxy receives a user ID but no email from the Claude apps gateway**

When requests reach your proxy with `x-claude-gateway-user-id` alone, and neither `x-claude-gateway-user-email` nor `x-litellm-end-user-id` is present, the developer's identity provider (IdP) token carried no email for the gateway to forward. That is how a Claude apps gateway upstream with `forward_user_identity: true` behaves in that case (the option needs Claude Code v2.1.233 or later). If the IdP does issue an email but stores it under another claim, point `oidc.email_claim` in `gateway.yaml` at that claim.